**`toolsListChanged` and `listChanged`: the two conditions for tool change notifications**

`toolsListChanged` and `listChanged` are the two settings that govern whether a Model Context Protocol (MCP) client receives `notifications/tools/list_changed`, the message announcing that a server's tools have changed. In protocol version 2026-07-28, the client must have requested `"toolsListChanged": true` in the filter of its `subscriptions/listen` request. The server must have declared `"listChanged": true` in its tools capability. The notification goes only to clients that asked, and only such servers offer it.